**Q: How does a project-artifact refresh know what changed on my PRs since the last build?**

It compares state data rather than re-reading the old prose. The project-artifact page has a state block, the `artifact-state` JSON, and for a PR-driven project its `workstreams` array holds one entry per PR with this shape:

```
{"repo", "number", "workstream", "draft", "ci", "unresolved", "state"}
```

Those seven fields are enough for the next refresh to report merged PRs, new PRs, CI flips and movement in review threads. The skill tells Claude to keep these exact keys so that successive renders diff cleanly.